**I'm building a live preview that shows a report filling in while Claude writes it as JSON. Which fields will type out smoothly, and which will just pop in?**

With JSON outputs, where you send a schema in `output_config.format`, the stream delivers one key with its value at a time. A long string, such as a report body, usually starts flowing word by word once its first 200 bytes are through.

These values can appear whole instead:

- lists of strings or lists of numbers
- strings whose schema uses `enum`, `const`, `format`, or `pattern`
- any long string on Amazon Bedrock or on Claude Models on Google Cloud (Google managed)

Make the preview handle both cases. On those two platforms, even the report body can show up in a single piece.